Smart Embed, one of the surfaces for integrating Zoom Contact Center, has two common login and origin problems according to the Contact Center reference in the partner-built Zoom plugin for Claude. In the first, the login popup completes but the embed never receives the session. In the second, a hosted environment fails even though a local HTML test works.